**Describing what a custom tool changes**

"Add an internal note to one support ticket and return the note ID." is a tool description that spells out the tool's effect. Wording of this kind matters in Claude Managed Agents (beta) when the server evaluates calls to a custom tool, one that your application runs, since the server depends on the `name` and `description` in the definition. Say what the tool changes whenever its definition sets `"permission_policy": {"type": "auto"}`.